**If I lower `max_tokens` or change `effort` mid-conversation, will the Claude API invalidate my earlier thinking blocks?**

No. On models with preserved thinking, such as Claude Opus 5.6, the Claude API runs a prefix check on each thinking block you send back: it verifies that the content before the block is unchanged since Claude produced it. Only `system`, `tools`, and messages take part in that comparison. Request parameters stay outside it, so you can change `model`, `effort`, `max_tokens`, `tool_choice`, `metadata`, `thinking.display`, and other parameters from one turn to the next without making the check fail. Editing the system prompt, a tool description, or an earlier message is a different matter, because those edits do count as changes.